Switching a Python admin script from an Admin API key to an access token takes a change of environment variables and no change of code. Set `ANTHROPIC_AUTH_TOKEN` to the token and unset `ANTHROPIC_API_KEY`, since the SDK sends the key when it finds both. The script below prints the ID and name of the organization with either credential, using `anthropic.Anthropic()` and the Claude Admin API method `client.organization.retrieve()`.

```python
client = anthropic.Anthropic()

org = client.organization.retrieve()
print(org.id, org.name)
```